# Configuration review: a proposed "Fully open" posture for a Claude organization

An admin submitted these values, noted from Organization settings > Plugins & skills (Policy tab) in Claude, and labeled them "Fully open":

```text
Skills:              On
User-created skills: On
Skill sharing:       On
Publishing:          Requires review
```

**Comment 1: the Publishing value does not match the label.** Fully open uses Publishing set to "Open", under which users publish to the org library freely. "Requires review" is a valid value, but each submission then needs approval from an owner or from anyone whose role has Libraries set to "Can manage". The third value, "Off", blocks publishing altogether.

**Comment 2: plugin group access is missing.** A governance posture is the stance on how freely skills (task instructions for Claude) and plugins (skills plus connectors) spread. It consists of three settings, User-created skills, Skill sharing and Publishing, together with the choice of which groups see or auto-install each plugin.

**Comment 3: the plan omits oversight.** Under Fully open, users create personal skills and share skills and their own plugins with peers and org-wide. Admins still monitor skill adoption and usage and curate plugins. Champions, the enthusiastic adopters who drive adoption in each department, run quarterly skill reviews.

**Comment 4: roles still matter.** Role-based access control (RBAC) governs access to capabilities such as Cowork and Code, including who can create and share skills. It operates within the org-level settings above.

**Comment 5: name the owners.** Automation leaves accountability with the organization's people. Whether a champion publishes a skill or a scheduled task (a saved prompt that Claude runs on a schedule) posts a digest to a shared channel, a person must be able to explain, defend and fix the output.